**Q: I'm building a Zoom integration that adds conference rooms and changes their settings. Which classic OAuth scope lets an app manage Zoom Rooms?**

Look at `room:write:admin`. The classic OAuth scopes reference in the Zoom plugin's oauth skill (`partner-built/zoom-plugin` in the GitHub repository anthropics/knowledge-work-plugins) describes it as "View and manage all users' Zoom Rooms information". For individual rooms, its associated APIs add a Zoom Room, delete one, and update a room's profile and settings. At the account level, it covers updating the Zoom Room account profile and the Zoom Room account settings. The same scope is also listed with Change Zoom Rooms app version, Use Zoom Room controls, Config Zoom Room Controller Apps and Delete a Zoom Room user device.